A solar installer in Arizona wants to find properties worth approaching. She has a few requirements in mind, and for each match she would like to know who owns it and how to reach someone.

According to its listing in the Claude marketplace, MAIA, a geospatial research engine for U.S. places, answers several kinds of question that fit her goal. It can say which places or properties match given criteria, who owns them, what is near them, and how many there are in an area. It can also produce a list of them with contacts or other details that MAIA researches for each row. She could first ask how many properties in her area meet her criteria, then ask for the list with owners and contacts. MAIA's agent builds each answer as a project with a map and a table.